**Picking an authentication secret for Claude Code Action**

Pro and Max users can create a Claude Code OAuth token on their own machine by running `claude setup-token`, and the result is saved in the repository as the secret `CLAUDE_CODE_OAUTH_TOKEN`. Anyone authenticating with an Anthropic API key instead, a value beginning with `sk-ant-`, saves it under the name `ANTHROPIC_API_KEY`. Only one of the two is to be chosen, according to the setup guide for the Claude Code Action in anthropics/claude-code-action.